CLAUDE.md rules in Claude Code stay with the main conversation even when a subagent skips them, as Explore, Plan, and subagents with `omitClaudeMd` do. Claude still has your CLAUDE.md when it reads those subagents' results, so most rules don't have to reach the subagent. For a rule that does, such as "ignore the `vendor/` directory," restate it in the prompt you give Claude when delegating.